**Decision guide: labelling systems and exports in a Claude for Manufacturing profile**

The config profile of the Claude for Manufacturing plugin records how each of a plant's systems is reached. These questions settle the label.

**Is the system Microsoft 365, Oracle NetSuite, Infor M3 or Autodesk Fusion?** These four are the only ones whose line under `### Systems` can say `live (supported)`.

**Is it any other system?** It says `live (custom)` once the `custom-connector` skill has connected it, and `file` until then. The fourth possible state is `none`.

**Were its connector options deferred at onboarding Step 12?** The line says `connector options not reviewed`.

```markdown
### Systems

- **ERP:** Oracle NetSuite - live (supported)
- **CAD:** SolidWorks - file
- **CMMS:** Limble CMMS - file - connector options reviewed 2026-09-08
- **Documents:** Microsoft 365 - live (supported)
```

The label matters because skills read the state and not the vendor name. "ERP live" holds when the ERP line says `live (supported)`, whether that line names Oracle NetSuite or Infor M3. "CMMS connector live" holds when the CMMS (maintenance system) line says `live (custom)`, whichever product it is. In the example above the ERP counts as live and the CMMS connector does not.

**Does data arrive as a file?** It gets its own row under `### Export files`, with the columns File pattern, What it is, System, Cadence and Covers. Onboarding Step 3 identifies the file, and the user has to confirm it, since inference alone is never accepted.

**Was the file dragged into the conversation instead of landing in the export folder?** Its cadence is recorded as `manual`. It serves a run that the user starts, but no scheduled skill can rely on it.